**`instanceof` order for Claude API errors in TypeScript**

`instanceof` is how code using the Anthropic TypeScript SDK identifies a caught Claude API error. The tests run in this order: `Anthropic.NotFoundError`, `RateLimitError`, `APIConnectionError`, then `APIError`. The last two cannot be swapped, because `APIConnectionError` is a subclass of `APIError` in TypeScript. Here `err` is the caught value.

```typescript
if (err instanceof Anthropic.NotFoundError) {
  // 404
} else if (err instanceof Anthropic.RateLimitError) {
  // 429
} else if (err instanceof Anthropic.APIConnectionError) {
  // network failure
} else if (err instanceof Anthropic.APIError) {
  // anything else from the API
}
```